The value `cloudDns` configures the `cma-sandboxes` Helm chart for Claude Managed Agents (beta) on a GKE cluster that uses Cloud DNS, with or without NodeLocal DNSCache. Add it at the top level of `cma-values.yaml`:

```yaml
gke: {dns: cloudDns}
```

Autopilot clusters use Cloud DNS, so they take this setting. For a Standard cluster, the DNS provider field on the cluster's Google Cloud console page shows the provider. A cluster on kube-dns without the cache needs no `gke` setting.